**Briefing: Gift Finder by Supraise**

Gift Finder by Supraise is a plugin with a listing in the Claude marketplace, at claude.com/marketplace/plugins/gift-finder-by-supraise. Its purpose, in the listing's opening words, is to "Find the right gift for anyone".

**What the user supplies.** The plugin works from two inputs. One is a description of the person who will receive the gift. The other is the budget, meaning the amount that the giver is prepared to spend.

**What comes back.** According to the listing, the user gets real products from major retailers in return for that description and budget.

**How the gift is sent.** Two options follow the search. The user can send the gift once, or can set up what the listing calls a "recurring surprise", which repeats where the first option is a single send.

**Where review and payment happen.** The listing closes with a short statement on this point: "You review and pay on Supraise." Both actions belong to the user, and both take place on Supraise, the name that also appears in the plugin's title.

Taken in order, the listing for Gift Finder by Supraise describes four stages: the user describes the recipient and the budget, receives real products from major retailers, chooses between a one-time send and a recurring surprise, and does the reviewing and paying on Supraise.